A ski-resort conditions assistant built on Claude has thirty stubborn eval failures, and the developer's habit is to answer all of them by lengthening the reference notes. Progress stopped three rounds ago.

For a stalled loop, the `/claude-api hillclimb` workflow (iterative tuning against a fixed eval) sorts failures into five root-cause buckets. The artifact is whatever is being tuned, here the notes.

| Bucket | Action |
|---|---|
| Artifact gap | Keep iterating content |
| Grader disagreement | Fix the grader, then re-grade every variant |
| Harness / infra | Fix the harness; exclude errored cases until then |
| Structural | Reorganize the artifact |
| Variance | Report best-so-far; offer more reps or a new target |

Only the first bucket responds to the developer's habit. A failure matching none of the five suggests that the notes may not be the bottleneck for those cases.